**`anthropic.mcp.server.name` and `anthropic.toolset.name` on tool spans**

`anthropic.mcp.server.name` holds the name of the MCP server that a tool belongs to. Among Claude's OpenTelemetry tool spans, it is set only on the spans that the Claude API emits for MCP tools, so spans from the Anthropic SDK don't have it. On the Messages API, its value is the `server_name` of the `mcp_tool_use` block.

`anthropic.toolset.name` is a separate string attribute. It holds the `toolset_name` of the `tool_use` block, for example `computer`, and it is set when the block has a `toolset_name`.